A brand editor reviewing Spanish campaign copy cannot remember whether the company translates its loyalty program's name or keeps it in English. She also wants to confirm that the tone matches what was approved before, and to see how a similar sentence was handled in earlier work.

Those answers live in her company's Smartling account, and the Smartling MCP server, available through the Claude plugin marketplace, can retrieve them. Its listing says it can look up glossaries, style guides, translation memory and linguistic packages to check terminology and brand voice. A glossary records approved terms, a style guide records writing rules, and translation memory stores past translations. Asking Claude with the plugin added, she can check the program name against the glossary, the tone against the style guide, and the sentence against translation memory.